Sofia manages laptops for a media company and has set up Claude Desktop so that staff sign in with one click. Since the domain gained a second login system, a few people reach a login that then turns them away.

Claude Desktop's one-click sign-in is set with the `loginSsoOrgDomain` device management (MDM) setting, and it doesn't check an identity provider's SCIM directory, the synced list of users and groups. This matters with split domains, where one domain has several identity providers (SSO applications), in beta for parent organizations enrolled in centralized management on Enterprise plans and Claude Platform.

If a provider is set to "Only people in its SCIM directory", unlisted people can still reach it through one-click sign-in, and they're refused afterward with "Access managed by your organization". To ask for a setting that names one identity provider, Sofia contacts her account team.